The "— pending" marker in the `/pre-meeting` template of Anthropic's Claude for Financial Advisors plugin may name only a system that the prep actually reads. With no custodian connected, the "Open account alerts" line and the "Scheduled transfers" item are omitted instead of being marked "pending". When no analytics ran, the "Current positioning" line and the "Portfolio analytics" block are omitted as well, with no "pending" and no line saying they weren't run.